Before approving a new tool for his analysts, Tomás, who heads a research team, wants an inventory of what comes in the package. He has the Claude marketplace listing for the Market Researcher plugin open and looks under "What's included".

Six components are named there. `competitive-analysis` is a framework for competitive landscape decks. `comps-analysis` builds comparable company analyses in spreadsheet format. `idea-generation` handles stock screening and investment idea sourcing. `pptx-author` produces a .pptx file on disk. `sector-overview` creates industry and sector landscape reports. The sixth, `market-researcher`, shares the plugin's name and produces sector or thematic market research packaged as a research note. Tomás can copy those six names into his approval memo as the contents of Market Researcher.